**Who in the MCP community works on how a client can tell that a server is really what it says it is?**

The Model Context Protocol (MCP) Security Interest Group has this in scope under the heading of server identity, attestation and admission. It works on requirements for establishing that an MCP server is what it claims to be before a client dispatches to it. The topic includes signed assertions, trust roots, and the boundary between verification done at the protocol level and verification done at the registry level. Two related groups touch the same ground: the Server Card Working Group and the Registry Working Group, where server identity, provenance and discovery metadata intersect with the Security Interest Group's admission concerns.